Comic scripts at a small webcomic studio are drafted by `claude-sonnet-5`, which gets plot guidance from a stronger model partway through. A developer switches that stronger model to Claude Opus 5.6, confirms that the two make a valid pair, and still sees `400 invalid_request_error`.

The studio uses the advisor tool (beta) of the Claude API, in which the top-level `model` is the executor and the tool's own `model` is the advisor. Pairing is only one cause of this error. Claude Opus 5.6 (`claude-opus-5-6`) requires data retention when it serves as the advisor, and a request from an organization that doesn't meet that requirement is rejected with the same 400.

The fix for such an organization is to name `claude-opus-5-5`, which is also a valid advisor for `claude-sonnet-5`:

```json
{
  "type": "advisor_20260301",
  "name": "advisor",
  "model": "claude-opus-5-5"
}
```